Deployment images for a community radio station are being rebuilt. A Ruby app writes show notes, a PHP site answers listener questions, and each image installs only the Anthropic SDK. Both apps are about to call Claude with the station's Google credentials.

Each image needs a second package. For Claude Models on Google Cloud (Anthropic managed), the Anthropic-operated Claude API reached through a Google Cloud project, Ruby and PHP install a Google authentication library beside the SDK. The Ruby gem is `googleauth`:

```bash
gem install anthropic googleauth
```

```ruby
client = Anthropic::GoogleCloudClient.new
```

The PHP package is `google/auth`, with a slash:

```bash
composer require anthropic-ai/sdk google/auth
```

```php
use Anthropic\GoogleCloud\Client;

$client = new Client();
```

The class names differ too: Ruby's is `GoogleCloudClient`, while PHP's is plain `Client` inside the `Anthropic\GoogleCloud` namespace. Both clients are in beta, and the latest SDK releases are the ones to use.